A wrong SDK Key, a browser error, a mistyped PIN or inactive session, and a non-HTTPS page are the four things to look for when a first cobrowse test goes wrong. The key, which sits in the CDN URL, is the check for an SDK that never loads. The browser console is where to look if no PIN appears. PIN accuracy and session activity matter when an agent cannot join. A failed connection calls for confirming HTTPS, with a loopback host acceptable during development. The Zoom plugin's get-started guide lists these checks for the Zoom Cobrowse SDK.